`hostname`, run by an agent, is a quick check of a Kubernetes install of self-hosted Claude Managed Agents. Start the session in the environment `default`, which the charts create, in place of the quickstart's `compose-sandbox`. The agent answers with the hostname of the pod that ran the command, and this listing shows a pod of that name next to the dispatcher's:

```bash
kubectl -n cma get pods
```

By default the pod goes away about 5 minutes after the agent's turn ends. When it isn't listed, have the agent run `hostname` once more.